# Anatomy and identity of a Claude Code subagent file

A custom subagent in Claude Code is a single Markdown file in two parts: YAML frontmatter between `---` lines, and a body that serves as the system prompt. Two separate properties govern it. The frontmatter decides what the subagent can do, and the file's location decides who has access to it. You may write the file yourself, or describe the subagent and its destination to Claude and let Claude produce it.

Consider `~/.claude/agents/code-improver.md`:

```markdown
---
name: code-improver
description: Scans files and suggests improvements for readability, performance, and best practices. Use after writing or modifying code.
tools: Read, Grep, Glob
model: sonnet
---

You are a code improvement specialist. For each issue you find, explain
the problem, show the current code, and provide an improved version.
```

Its `tools` list of Read, Grep, and Glob is how the request for a read-only subagent is met, and `model: sonnet` selects Sonnet.

The `name` field alone gives the subagent its identity in user and project scope. Claude Code scans both `~/.claude/agents/` and `.claude/agents/` recursively, so this file could be moved into a subfolder such as `agents/review/` or `agents/research/` and would still be identified and invoked as `code-improver`.

Plugins follow a different rule. Claude Code also descends into the subfolders of a plugin's `agents/` directory, but it builds the subfolder into the subagent's scoped identifier. A plugin named `my-plugin` that ships `agents/review/security.md` yields the identifier `my-plugin:review:security`, with the `review` folder as the middle segment. A subfolder is thus a filing convenience in project and user directories and a part of the identifier inside a plugin.